**How Claude Desktop performs actions on a computer**

When Claude in Claude Desktop carries out an action on a user's machine, such as creating a document, it can do so by using a tool, subject to the user's approval. Tools of this kind are exposed by programs that run on that same computer and offer their capabilities to Claude Desktop over a standardized protocol. Those programs are local Model Context Protocol servers, usually called local MCP servers.